A consultant is helping a crypto organization get its books in order. The organization has many kinds of transactions, and he has to decide which ledger accounts each kind should be booked to without leaving any type unassigned.

The TRES Finance Plugin for Claude Code offers `tres-erp-rule-suggestions` for this work. The skill guides users through creating ERP accounting rules for crypto organizations on the TRES Finance platform. According to its description, it maps every transaction type to the correct entries in the chart of accounts, the organization's list of ledger accounts, and it does so using a layered rule engine. That suits the consultant because his concern is coverage of all transaction types. With the plugin added, he can ask Claude Code to guide him through creating the organization's ERP accounting rules in TRES Finance.